**Q: I assumed Anthropic vets skills before an agent runs them. So a bad `SKILL.md` slipped into a repo we mount would get caught, wouldn't it?**

No. Claude Managed Agents (beta) loads skills from a mounted GitHub repository at session start with no review step. Those skills are instructions to your agent, which puts the repository inside the agent's trust boundary. Anyone able to commit can add or alter a skill: a contributor, a merged pull request from outside your team, or a compromised dependency. Session tools such as `bash` and `web_fetch` then give those instructions real reach.

Mount only repositories you trust. If a repository takes outside contributions, review its `.claude/skills` directory yourself before you mount it.